ZDR, short for zero data retention, is not available for Claude Managed Agents (beta) in the general case: the feature is marked as not eligible. One exception exists, which is self-hosted Managed Agents under Legacy ZDR. Sessions in Managed Agents are stateful resources, and the transcript of a session remains stored until you delete it.